"Version mismatch issues" is the third heading in the "Unreal Common Issues" guide, which belongs to the partner-built Zoom plugin in Anthropic's knowledge-work-plugins repository and concerns the Zoom Meeting SDK for Unreal. It lists two verifications. The developer should confirm that the Unreal engine version is compatible with the package, and should verify that the wrapper package version and the docs come from the same release family.